**`time_bucket_width` is omitted for a per-profile usage report**

`time_bucket_width` is left out of a Usage and Cost Analytics API call when the goal is one row for each user profile. The other requirement is to group by `user_profile_id` and by nothing else. The combination works on the usage endpoint and on the cost endpoint. A profile receives a row only if it had usage in the requested time range. Apps on Linked billing, in the Claude Platform OAuth Beta Service, use this to read usage by customer.